**Are devs saying yes to Claude Code's edits?**

*Beginner question, sorry. The Claude Code Analytics API gives me counts under `tool_actions`. How do those become something like "90% approved"?*

For each tool type, compute `accepted / (accepted + rejected)`. The counts are proposals that the user accepted or rejected for the Edit, MultiEdit, Write, and NotebookEdit tools. An `edit_tool` entry with 45 accepted and 5 rejected gives 45 / 50, or 90 percent.

This Python loop handles one record:

```python
for tool, counts in record["tool_actions"].items():
    total = counts["accepted"] + counts["rejected"]
    if total:
        print(tool, counts["accepted"] / total)
```

The `if total` guard avoids dividing by zero when a tool has no proposals. An actor can have several records for one day, so add up the counts across those records first and divide afterward.